**Experienced dev, new to Claude. If I printed the final task prompt from Anthropic's Python Acme Insurance bot, what would I see top to bottom?**

You'd see five parts in the order of this list:

```python
TASK_SPECIFIC_INSTRUCTIONS = " ".join(
    [
        STATIC_GREETINGS_AND_GENERAL,
        STATIC_CAR_INSURANCE,
        STATIC_ELECTRIC_CAR_INSURANCE,
        EXAMPLES,
        ADDITIONAL_GUARDRAILS,
    ]
)
```

Three static-context blocks lead: general company information, then car insurance, then electric car insurance. The sample conversations in `EXAMPLES` come fourth, and the rules in `ADDITIONAL_GUARDRAILS` finish the string. What you won't see is the persona. The role text lives in its own constant, meant for the system prompt, and is not part of the join:

```python
IDENTITY = """You are Eva, a friendly and knowledgeable AI assistant for Acme Insurance
Company. Your role is to warmly welcome customers and provide information on
Acme's insurance offerings, which include car insurance and electric car
insurance. You can also help customers get quotes for their insurance needs."""
```